**`Esc` while Claude waits on an MCP task**

Pressing `Esc` while Claude waits for an MCP task's result in an interactive Claude Code terminal session ends the call, and Claude Code then asks the server to cancel the task. Reaching the wall-clock limit or the idle timeout has the same effect. An MCP task is a long job on a Model Context Protocol server, and Claude waits for one when `CLAUDE_CODE_MCP_AUTO_BACKGROUND_MS` is `0` or `CLAUDE_CODE_DISABLE_MCP_TASK_BACKGROUND` is `1`.